Claude Cowork lets a user delegate work to Claude while staying in control of it. Claude's actions appear in the sidebar, so the user can see what is being done. The user can interrupt and redirect the task at any point. Before anything consequential, Claude asks for approval; examples are sending an email, posting a message and changing a file outside the working folder.